Downloading files and sending them was how results left the Claude Science desktop app before it closed. To get a result to a colleague today, you share a link to that result from Claude Science, which now lives in Claude. Sharing analyses with teammates is also possible there, on Team and Enterprise plans.